Text is the only content type that a failed tool result can hold in the Claude Messages API. Take a charting tool that breaks halfway and has a partial image: the application describes the problem in words and leaves the image out of the `tool_result`. The limit covers results marked `status: "failed"` under async tools and results marked `is_error: true`. Including the image, or any other non-text block, brings back a 400 error with the message ``all content must be type `text` if `is_error` is true``.